**The 33-day check on an end customer's bucket project**

The 33-day check decides whether an end customer's Google Cloud project can hold the buckets that a platform will set on their user profile for Enterprise Frontier Safeguards (EFS, beta) on Claude Models on Google Cloud (Google managed). If an organization other than the platform's has had EFS buckets in that project within the last 33 days, the platform has the end customer use a separate project. The earlier organization might be a different platform's, or it might be the end customer's own.